The Plugins API can show a newest version of an organization-owned plugin that differs from the served version, the one members have. As announced on December 18, 2026, a Git-synced update can wait for its content scan while members keep their current version. Anthropic said that the change would reach organizations gradually and asked developers to update any code that treats the newest version as served.